A researcher studying a rare disorder plans to give every participant the treatment, with no comparison group, and expects reviewers to ask why. The clinical-trial-protocol skill in Anthropic's anthropics/healthcare repository has Claude answer this in subsection 4.2, Scientific Rationale for Study Design. A single-arm trial like hers is justified by rare disease, no standard comparator, ethical considerations or regulatory precedent, citing similar trials.

The skill supplies grounds for the other choices too. A randomized controlled trial is justified as the gold standard for efficacy, as a regulatory requirement, or on ethical grounds. Placebo is justified when no effective treatment exists, or in a design of placebo plus standard care. An active comparator is justified as the current standard of care or as a regulatory preference. The README notes that generated protocols do not substitute for FDA Pre-Submission meetings.